**`claude plugin tag` keeps exiting with 1 on my Claude Code plugin. What makes it refuse, and will `--force` get me past all of it?**

The command exits `1` and prints the reason whenever it can't tag safely, so read that message first. Three reasons are common:

* There is no `version` in `plugin.json` or the marketplace entry
* The tag already exists
* The working tree is dirty

The `-f, --force` flag skips two checks: the dirty-working-tree check and the tag-already-exists check.

```bash
claude plugin tag plugins/formatter --force
```

A missing version isn't among the checks that `--force` skips. The tag name is built as `<name>--v<version>`, so fix that case by adding the `version` field.